# Memory versions on Amazon Bedrock

In the Claude API beta for Amazon Bedrock, a memory store holds memories, and each memory has a history. The entries in that history are called memory versions. One version records a single change and who made it, and the API represents it as a `BetaManagedAgentsBedrockMemoryVersion` object.

The history grows by a simple rule: every change to a memory adds one version. The route the change took makes no difference. A change sent through the API adds a version, and so does a change made through a memory tool. Someone who wants to know how a memory reached its present state can therefore look at its versions whichever way it was edited.

A single entry is read with the Retrieve a Memory Version endpoint:

```
GET /anthropic/v1/memory_stores/{memory_store_id}/memory_versions/{memory_version_id}
```

The call returns one version of a memory in the named store.

The author of the change appears in the version's `created_by` field. In the example response for this endpoint, the author has the type `session_actor` and is described by three identifiers:

```json
"created_by": {
  "session_id": "sesn_011CZkZAtmR3yMPDzynEDxu7",
  "session_thread_id": "sthr_011CZkZVWa6oJjw1rgXZpnBt",
  "tool_use_id": "sevt_011CZkZHLu7fYzm1hXNPeRjv",
  "type": "session_actor"
}
```

Each of these values begins with its own prefix: `sesn_` for `session_id`, `sthr_` for `session_thread_id`, and `sevt_` for `tool_use_id`. This block is one example of an author, taken from one sample version.